Polling a Claude API message batch and streaming its results both require saying which batch is meant, so the return value of the submitting call has to be kept. In the Claude PHP SDK, `$client->messages->batches->create(requests: [...])` hands back a batch object. The same value from that object is given to `retrieve()` while waiting and to `resultsStream()` afterward, and that value is `$batch->id`.

```php
$batch = $client->messages->batches->create(requests: $requests);
$batchId = $batch->id;

// Poll $client->messages->batches->retrieve($batchId) until processingStatus === 'ended'.
foreach ($client->messages->batches->resultsStream($batchId) as $entry) {
    echo $entry->customID, "\n";
}
```